**Decision guide: what to connect before running Brand Voice discovery**

The quick start for Brand Voice, Tribe AI's plugin for Claude Cowork, asks for at least one connected platform after installation, and recommends Notion. The choice matters because `/brand-voice:discover-brand` searches connected platforms for style guides, pitch decks, email templates, transcripts and design systems, then distills the strongest signals into one current source of truth. Match the connection to where your materials live.

- **Your company relies heavily on Atlassian.** The Atlassian MCP connector offers deep Confluence search plus Jira context.
- **Official brand docs, shared decks and style guides are in cloud file storage.** Connect Box.
- **Documents and email templates are in SharePoint, OneDrive, Outlook or Teams.** Microsoft 365 covers all four.
- **The brand is defined in a design system.** Figma supplies color, typography and design tokens, which inform voice.
- **The best evidence is in conversations.** Gong provides sales call transcripts and analysis, and Granola provides transcripts and notes from sales, customer and strategy meetings.
- **Materials are in Google Drive or Slack.** These are native Claude integrations, so no MCP connector has to be installed. Connecting them in Claude Desktop or Cowork makes them available as tools. Google Drive covers brand documents, style guides, marketing materials, Docs and Slides. Slack covers brand discussions, channel searches, pinned guidelines and informal voice patterns.
- **You already know which files matter.** You can point Claude at specific documents instead.

Once a platform is connected, run `/brand-voice:discover-brand`, optionally followed by a company name. Follow it with `/brand-voice:generate-guidelines` for durable guidelines from the discovery report, and use `/brand-voice:enforce-voice` for customer-facing content.